One connected tool appears in all seven tasks: the CRM, which alone serves pipeline review, forecasting and record updates. Email joins it for call summaries, call prep and outreach. The calendar is added for call prep and booking meetings, and the call recorder for call summaries and call prep. Chat supports call summaries, data enrichment supports account research, and sales engagement tools support outreach. This mapping comes from the README of the sales plugin in Anthropic's knowledge-work-plugins repository.